**Sprint tickets: modernizing a desktop automation service on the Claude API**

These three tickets cover a service that uses Computer Use, Agent Skills and long streamed conversations.

**Ticket 1: Move Computer Use to the toolset**

The service is built on the `computer_20251124` Computer Use tool. The target is `computer_toolset_20260801`, and documented migration steps exist for exactly this move, so the work follows them instead of only swapping the identifier.

Done when:
- The service is set up around the toolset's member tools.
- The toolset's configs have been chosen and reviewed.
- Result handling deals with `toolset_name`.
- The team has decided whether to use batch actions, which the toolset offers.

**Ticket 2: Migrate Skills off `skills-2025-10-02`**

Agent Skills are folders that use the `SKILL.md` format, and the Skills API is at `/v1/skills`. The service still references `skills-2025-10-02`, which has its own migration steps.

Done when:
- Those steps are complete for every place that `skills-2025-10-02` appears.
- Each skill folder has been checked against the `SKILL.md` format.
- Calls to `/v1/skills` have been retested.

**Ticket 3: Add Compaction**

Compaction in the Claude API is set up with a trigger config. It applies to a set of supported models and involves beta headers. It can be used while streaming, so the service does not have to give up streamed responses.

Done when:
- The service's model is confirmed to be among the supported ones.
- The beta headers that apply are sent.
- The trigger config is written and tested on a streamed conversation.